**When `updateSettings()` rejects**

`updateSettings()` on the TypeScript Agent SDK's `Query` object writes one allowlisted key to a settings file on disk. It rejects in three cases:

- The request carries a key other than the one the source allows, which is `outputStyle` for `"localSettings"` and `effortLevel` for `"userSettings"`.
- The session runs over a remote transport.
- The session's `settingSources` exclude the source you named.

The method also can't remove anything: deleting a key isn't supported.